**Q: First project with the Claude API. Where do I tell Claude "you're a support agent for our bike shop" so it has that role?**

That's a system prompt, and the Claude Messages API (`POST /v1/messages`) takes it in the optional top-level `system` parameter. A system prompt gives Claude context and instructions, for example a role to play or a goal to pursue. The value can be a single string or an array of text blocks; a string is enough here:

```json
{
  "model": "claude-sonnet-5-6",
  "max_tokens": 1024,
  "system": "You are a support agent for a bike shop.",
  "messages": [{"role": "user", "content": "Do you fix flat tires?"}]
}
```